**Q: Some people in our Claude for Government organization ask why they can't add their own skills in Claude Desktop. Is there an admin control for this, and does it cover uploads too?**

Yes, the administrator setting is **Let members create skills**. In Claude for Government it controls whether members can create or upload skills of their own, so it covers both writing a new skill and uploading a skill file. A skill here means a set of instructions, with optional scripts and resources, that Claude loads when a task matches it.

Check that setting when members report that they can't add skills. When administrators allow it, members click **Add** on the **Plugins > Skills** page (**Customize > Skills** on earlier versions) to write or upload one.